Marta wrote a script that logs the estimated cost before every model change in Claude Code. Now she wants a second log of the changes that actually happened, and she would rather not write another parser.

She can reuse hers. A hook is a handler Claude Code runs automatically at a lifecycle event, and a command hook reads JSON on stdin. The `PostModelSwitch` hook (Claude Code v2.1.251 or later) runs after the session's model changes and receives the same fields as `PreModelSwitch`, including `from_model`, `to_model`, `requested_model`, `source`, `context_tokens`, `cache_ttl` and `estimated_cache_write_usd`. Her script can tell the two events apart by `hook_event_name`, which is `"PostModelSwitch"` after the change. It should also accept the two extra `source` values `"auto"` and `"resume"`. This hook can't block anything, because the model has already changed.